A software vendor serves many client businesses through its Anthropic organization. One client supplies its own encryption key, and Nadia, the vendor's backend lead, wants that key tied to this client alone.

The Anthropic Terraform provider handles this through the `user_profile_id` argument of `anthropic_external_key`. It takes the ID of a user profile, which represents one of your customers, and binds the key to that profile. Nadia binds the client's key to the client's own user profile:

```terraform
resource "anthropic_external_key" "example_external_key" {
  user_profile_id = "<user_profile_id>"
  provider_config = {
    aws = {
      kms_arn = "arn:aws:kms:us-east-1:111122223333:key/abcd1234-5678-90ab-cdef-000011112222"
    }
  }
}
```

Both values are placeholders. A key bound this way can only be attached to a Workspace that has the same user profile. The binding cannot be changed later, so Nadia confirms the ID before she applies.